# Glossary: terms behind WIF automation on the Claude Admin API

**Workload Identity Federation (WIF) resources.** The Admin API can create and manage three kinds in code: service accounts, federation issuers and federation rules. Their endpoints use the `/v1/organizations` path prefix, like the rest of the Admin API.

**`org:admin`.** This OAuth scope must be on the bearer token of every WIF management request. It reaches the whole organization, and these endpoints disregard any workspace binding. Anthropic issues it only to users and service accounts that hold the admin role.

**User token and federated token.** A token from your own login acts as you. A federated token acts as a service account, and some WIF management operations are closed to it.

**`subject_prefix`.** This rule field is compared exactly unless its last character is `*`. On an `org:admin` rule, `repo:my-org/my-repo:*` also admits GitHub Actions `pull_request` runs, forks included, so anyone able to open a pull request could mint an admin token. A protected branch such as `repo:my-org/my-repo:ref:refs/heads/main` is the subject to pin.

**`jti` claim.** GitHub Actions identity tokens carry it. By default, Anthropic accepts such a token once and rejects a second command that presents it.

**Federation profile.** This `ant` CLI profile caches the access token between commands, which suits jobs that run `ant` several times. Environment variables and the `--federation-rule`, `--organization-id`, `--service-account-id` and `--identity-token-file` flags trigger a new exchange on every command.

**`ANTHROPIC_WORKSPACE_ID`.** A workload needs it only when its rule is enabled for all workspaces or for more than one. Unlike the SDK, the CLI passes the workspace into the exchange only through a federation profile that sets `workspace_id`, chosen with `ANTHROPIC_PROFILE`. The `--workspace-id` flag never reaches the exchange.